A header value that looks like Base64 is not decoded by an MCP server unless it is fully wrapped. The bare text `SGVsbG8=` is taken as those exact characters, because nothing at its start signals encoding. Likewise `=?base64?SGVsbG8=` is read literally, because it never closes with `?=`. These two outcomes are the "Missing prefix" and "Missing suffix" conformance cases of SEP-2243, the Model Context Protocol proposal created on 2026-02-04 that standardizes HTTP headers for the Streamable HTTP transport.